A contractor building an internal budget tool for a retail chain can read everyone's Claude spending caps, but every attempt to change one is refused. He also asks whether he can commit the key to the repository to save setup time.

The refusal points to scopes, the permissions attached to an Admin API key. In the Claude Enterprise Admin API (public beta, Enterprise plans with usage credits enabled), all GET spend limit endpoints require `read:spend_limits`, while POST and DELETE endpoints require `write:spend_limits`. His tool needs a key with both.

Every request goes to the base URL `https://api.anthropic.com` and carries the key in the `x-api-key` header:

```bash
curl https://api.anthropic.com/v1/organizations/spend_limits/effective \
  -H "x-api-key: $ADMIN_API_KEY"
```

Committing the key is out: it must not be checked into source control or shared publicly.